A private equity associate has a growth rate of 16.4%, a market share of 21.4% and a multiple of 9.69 in his model. Putting them on a slide unchanged looks cluttered, but he worries about rounding too hard.

Typical conventions for this appear in the pitch-deck skill of the Pitch Agent plugin, in Anthropic's financial-services GitHub repository. CAGR, the compound annual growth rate, goes to a whole percent or half percent, so 16.4% becomes 16% or 16.5%. Market share goes to the nearest 5% or matches the source, so 21.4% can become 20%. Multiples take one decimal, so 9.69 becomes 9.7x.

His worry is covered by the skill's governing principle: "Rounding should not materially change the figure. For smaller values, use finer precision." The conventions are also meant to be adjusted to the magnitude of the values and the template's style.